"The install finished without errors, but my shell says the command doesn't exist." A student building a thesis tool has just used `go install` to get `ant`, the official Claude Platform CLI, and typing `ant` does nothing useful.

The likely cause is that his shell isn't searching the folder where Go put the binary. After `go install`, `ant` sits in `$HOME/go/bin` by default, or in `$GOPATH/bin` when GOPATH is set. He can see the base directory with:

```sh
go env GOPATH
```

The fix is to add the Go bin directory to his PATH, the list of folders that the shell searches for commands. This line goes in his shell profile, such as `.zshrc` or `.bashrc`:

```sh
export PATH="$PATH:$(go env GOPATH)/bin"
```